**Q: I've been handling `CronCreate` results for a while and just noticed `maxAgeMs` and `otherOneShots`. What do they tell me?**

Both are optional fields of `CronCreateOutput` in the Claude TypeScript Agent SDK:

```typescript
maxAgeMs?: number;
otherOneShots?: Array<{ id: string; humanSchedule: string; prompt: string }>;
```

`maxAgeMs` concerns recurring jobs: it is the age at which a recurring job ends. It requires Claude Code v2.1.330 or later.

`otherOneShots` applies when the job you just created is one-shot, meaning it doesn't recur. It lists other session-only one-shot jobs that haven't fired, each with its `id`, `humanSchedule` and `prompt`. The list is capped at 10 entries and covers session-only jobs, so don't treat it as a full inventory of what is scheduled.